**`org:admin` credentials for member, key and destination changes**

An `org:admin` credential is the one to give an Anthropic Terraform provider block that changes workspace members, external keys or OpenTelemetry destinations on the Claude API. A personal or service account key scoped to the organization isn't the right choice there. The risk shows with destinations. When an apply replaces a destination's credentials and the API refuses the key, the old credentials remain in place, and exports stop once your observability platform revokes them.